**Q: My understanding is that the deal-tracker skill in Anthropic's investment-banking plugin only handles sell-side M&A where we're the lead. Is that right?**

No, it covers more than that. The deal-tracker skill in anthropics/financial-services offers four values for deal type: sell-side, buy-side, financing and restructuring. The bank's role is a separate field with three values: lead advisor, co-advisor and fairness opinion. Both fields are captured for each deal during the skill's Deal Setup step. A buy-side mandate on which the bank is co-advisor, for example, would be recorded with buy-side as the deal type and co-advisor as the role, alongside any sell-side deals the bank is leading.